The Universal build of Claude Desktop for macOS is a download that is compatible with both Intel machines and Apple Silicon machines. It supports all Mac hardware. For administrators on Team or Enterprise plans who deploy Claude Desktop centrally, this build covers target Macs regardless of which of the two processor families they contain.